**Q: Hooks in my Claude Code plugin get `CLAUDE_PLUGIN_OPTION_*` variables, so I figured my background monitor would too. It sees nothing. How do I pass it the user's setting?**

You can't pass it through Claude Code. A monitor, declared under `experimental.monitors`, is a shell command that Claude Code runs as a persistent background process, and neither delivery method for `userConfig` values reaches it.

A `${user_config.*}` reference in the monitor's `command` is rejected, and the monitor fails with an error instead of running, since a shell would re-parse the substituted value. The `CLAUDE_PLUGIN_OPTION_<KEY>` variables are exported to hook processes, but monitor processes don't receive them. Your monitor script therefore has to obtain the value on its own.